Priya administers Claude for an engineering firm on the Enterprise plan, and the firm has set up custom roles for its contractors, analysts and designers. She wants the skills and plugins that contractors and analysts upload for their own use to be checked for misuse, and she'd like to decide that role by role.

Skill and plugin security scanning in Claude Enterprise supports this. The scan looks for signs that a skill or plugin misuses its access, and keeps one that fails from being used. In an organization with custom roles, Priya chooses which members' own uploads and edits are scanned by turning on the **Skill and plugin security scanning** capability for every role that should have scanning. Here that means the contractor role and the analyst role. Scanning doesn't apply to organizations using CMEK, ZDR, or HIPAA configurations.